**We have a parent organization with several linked Claude Enterprise orgs under it. Do I need a separate key in each one to download plugin archives?**

Not if you hold the right kind of key. A `read:org_audit` or `read:compliance_org_data` key created for all of the parent organization's linked organizations can download archives in any organization under that parent that has access to the Plugins API, including plugins in members' personal marketplaces. On the Download Plugin Version Archive endpoint, name the child in the `organization_id` query parameter, as its UUID or its `org_`-prefixed ID:

```bash
curl "https://api.anthropic.com/v1/organizations/plugins/$PLUGIN_ID/versions/$VERSION/content?organization_id=$ORG_ID" \
    -H 'anthropic-version: 2026-10-21' \
    -H "Authorization: Bearer $ANTHROPIC_API_KEY"
```

The `read:compliance_org_data` scope works only while the Compliance API is enabled, and a `read:plugins` key is limited to its own organization.